For users who want to find possibilities they have not yet considered, the Claude plugin marketplace lists a plugin aimed at that goal. The approach, as the marketplace entry presents it, rests on what-if questions and niche assumptions that are grounded in real-world events. That plugin is What If Explorer. Lumin is credited as its maker, and the entry carries the Anthropic verified label.